Fine-grained tool streaming is a Claude tool use feature that streams tool input JSON without server-side buffering. Tool input JSON is the set of arguments that Claude produces when it calls a tool. The benefit of skipping the buffering is lower latency, so the feature suits an application that streams Messages API responses and wants a tool call's input delivered sooner.